**Q: I'm new to Inference hooks. The incoming POST has a `webhook-id` header and the JSON body has a `request_id`. Are these two separate identifiers that I need to track?**

No, they hold the same value. In a request that Anthropic sends to your AI security server (the HTTPS service that returns allow or deny verdicts for Inference hooks, a feature available only to Claude Enterprise organizations), the `webhook-id` header equals the `request_id` field in the body. Code that has only seen the headers and code that has only parsed the body are therefore looking at one identifier. It is unique for each delivery, and a retry after a failed connection reuses it, so a single stored copy is enough to identify the delivery.